Getting an `org:admin` access token for Claude Platform's Admin API takes four steps in the latest version of the `ant` CLI, run in a shell reserved for admin work. List the profiles and note the active one, shown by an asterisk. Clear the API key variable. Sign in under a separate profile, then export the token.

```bash
ant profile list
unset ANTHROPIC_API_KEY
ant auth login --profile admin --admin
export ANTHROPIC_AUTH_TOKEN=$(ant auth print-credentials \
  --profile admin --access-token)
```

What puts `org:admin` on top of the normally requested scopes is `--admin`.